Festival week is near, and the program-booklet generator for a short-film festival is moving from its author's laptop into an automated build pipeline. On the laptop she logs in through a browser window. In the pipeline, nobody is present to click anything.

Claude Platform recommends different authentication for the two places. For local development, the recommendation is signing in with the `ant` CLI:

```bash
ant auth login
```

This opens the browser, and afterwards the SDK and the CLI use the credentials automatically unless `ANTHROPIC_API_KEY` is set.

For code that runs in CI, or on a server that has an identity provider, Workload Identity Federation is what to set up instead. She therefore keeps CLI sign-in for editing and testing the generator on her laptop, and configures Workload Identity Federation for the pipeline's Claude API calls.